Priya maintains a Rust service that runs on her laptop, on a staging box and in production, and she has written a long `match` block that decides which login each machine should use. The Anthropic Rust SDK already makes that decision. When neither `ANTHROPIC_API_KEY` nor `ANTHROPIC_AUTH_TOKEN` is set, the builder's `build` method looks for a credential and uses the first one it finds:

1. The profile named by `ANTHROPIC_PROFILE`.
2. A workload identity, configured through environment variables such as `ANTHROPIC_FEDERATION_RULE_ID`.
3. The active profile, where `ant auth login` saves a login by default (`ant` is Anthropic's command-line tool).

Priya can drop her own selection code and give each machine the environment it needs. The search is skipped if she sets a credential on the builder, or sets an `authorization`, `api-key` or `x-api-key` header through `default_header` or `ANTHROPIC_CUSTOM_HEADERS`.